**Reviewing a PR that sets the URL to `https://llm-gateway.example.com/v1/model/invoke` with `format: bedrock-invoke`. Anything wrong with it?**

It's missing the model placeholder. With the `bedrock-invoke` format (Amazon Bedrock's InvokeModel format) on a self-hosted Claude Managed Agents server, `inference.gateway.url` is the gateway's model route, and `{model}` marks where the model ID goes. The URL must also be `https://` and end in `/invoke`, which the PR already gets right. A corrected block:

```yaml
inference:
  provider: gateway
  gateway:
    url: "https://llm-gateway.example.com/v1/model/{model}/invoke"
    format: bedrock-invoke
    model_map:
      claude-opus-5-6: "us.anthropic.claude-opus-5-6"
      claude-sonnet-5: "us.anthropic.claude-sonnet-5"
```

While you're reviewing, confirm that every `model_map` value is quoted and that each model your agents name has an entry, since the server refuses a model without one.